**Forum answer: "Can I switch memory sync off to cut request volume?"**

> Our Python workers for Claude Managed Agents (beta) self-hosted sandboxes send more memory-store requests than we'd like. Is `memory_sync_interval=None` the fix?

Only if no session on those workers ever attaches a memory store. `None` (`null` in TypeScript, a negative duration in Go) disables memory support entirely. A session with stores attached still runs, and its system prompt still describes the stores, but the worker neither downloads nor syncs them. The agent is told about memories that aren't there.

To keep memory and send fewer requests, lengthen the interval. It defaults to 15 s with a 5 s minimum. Shorter values narrow the window in which a local copy is stale and cost more requests, so a longer value trades in the other direction.

```python
worker = EnvironmentWorker(
    client,
    environment_id=environment_id,
    environment_key=environment_key,
    workdir="/workspace",
    memory_sync_interval=30,
    memory_sync_deletions="log_only",
)
```

Python also accepts both memory options through the `client.beta.environments.work.worker()` factory. In TypeScript they belong in the object passed to `new EnvironmentWorker({...})`, and in Go in `environments.EnvironmentWorkerOptions`.

Watch the unit if other services use another SDK. Python counts seconds, TypeScript's `memorySyncIntervalMs` counts milliseconds and Go's `MemorySyncInterval` is a duration. Ten seconds is therefore `10`, `10_000` and `10 * time.Second` respectively.

One related trap is using `None` to make failing work items stop failing. While memory support is enabled, the worker needs the work item's per-session `secret` for any session with stores attached, and it fails the item when the `secret` is absent instead of running without memory. Disabling memory gives you a memory-less session in place of that failure. Forward `ANTHROPIC_WORK_SECRET` into the sandbox instead.